**Picking the parent hostname so one proof lasts for every subdomain**

A developer planning redirect URIs on several subdomains gains from placing the homepage at the parent. With `https://www.example.com` as the homepage, the leading `www.` is ignored, `example.com` gets proven, and both `app.example.com` and `auth.example.com` are covered from then on, since a proof doesn't lapse. Placing the homepage at `app.example.com` would miss its sibling `auth.example.com`. The homepage's hostname, less that `www.`, is what Linked billing (Claude Platform OAuth, beta) treats as the app's domain.